A podcast-hosting service generates show notes with Claude. Its engineers share one secret string over chat, using it on their own machines and in the build pipeline, and a new hire asks whether there are other ways to connect.

Claude Platform's authentication options include CLI sign-in, Workload Identity Federation, App Attest and API keys, and its Authentication guide compares them. For local development, signing in with the `ant` CLI is recommended:

```bash
ant auth login
```

The command opens a browser. Afterward the SDK and the CLI use those credentials automatically unless `ANTHROPIC_API_KEY` is set, so a leftover variable on an engineer's machine keeps the sign-in from being used. For code running in CI or on a server with an identity provider, set up Workload Identity Federation instead. An API key is supplied for the current shell session with `export ANTHROPIC_API_KEY="sk-ant-..."`.